**Register, save, read: matching each EFS job to a Python method**

A platform that brings its own key to Enterprise Frontier Safeguards (EFS, beta) for Claude on Google Cloud has three Admin API jobs, all done with an admin token. Registering the key with Anthropic is the only one outside the SDK's beta namespace: `client.organization.external_keys.create`. Assigning that key and the buckets to regions uses `client.beta.organization.providers.google.projects.data_controls.update`. Reading the saved settings uses `.retrieve` on the same beta path. The first job returns an object whose `id` begins with `ekey_`, and the second takes that ID under a region name:

```python
cmek = {
    "type": "enabled",
    "external_key_ids": {"us": external_key.id},
}
```